**Does working AWS authentication mean Claude is ready to call?**

Valid AWS credentials are only part of the setup for Claude on Amazon Bedrock. The account also has to subscribe to Anthropic models, and which models it can reach depends on the AWS region, because availability varies from one region to another. AWS publishes the current regional picture in its model availability documentation. To make the request itself for the `bedrock-runtime` endpoint, open the AWS Console, go to Bedrock, and choose Model Access.